When a regional director at an electronics chain mentions the next technology rollout, the store managers roll their eyes, and he wants to know whether they are simply resisting change. Anthropic's Enterprise AI Transformation Guide for Retail says their doubt about AI has a fair basis. Retail professionals, it notes, have seen initiatives that promised easier work but added burden and lost customer trust. It lists five: e-commerce platform migrations that disrupted sales during peak season, "omnichannel" systems that created more integration problems than solutions, personalization engines that recommended irrelevant products, inventory systems that showed phantom availability, and marketing automation that generated off-brand content. The guide concludes that "this history creates legitimate skepticism," and it advises acknowledging those past disappointments rather than ignoring them.